Whether your team operates Kubernetes or just a VM with Docker and Docker Compose, either can host the components that expose private Model Context Protocol (MCP) servers to Claude Platform, provided at least one such server is running in your network. The tunnel object comes from the Console or the API, or the Helm chart's setup hook makes it at install time. Those components form the tunnel stack of MCP tunnels, a research preview.